Comparing implied volatility, the level that option prices reflect, with realized volatility, the movement that actually occurred, is how one workflow in the LSEG plugin for Claude looks for trading opportunities. The same workflow analyzes the vol surface and prices specific options with full Greeks (price sensitivity measures). The plugin's marketplace listing gives it the name Option Volatility.